**Q: I'm new to Claude Code and signed in with my Console account. I figured any Anthropic login would do, but cloud sessions won't start. What am I missing?**

The type of sign-in matters. Claude Code cloud sessions require a claude.ai sign-in and are not available with a Console sign-in. Two errors state this:

```
Cloud sessions aren't available with this Console sign-in. They need a claude.ai sign-in.
Cloud sessions need a claude.ai sign-in
```

Either one means you should sign in to Claude Code through claude.ai and then try the cloud session again. A claude.ai sign-in is required, but your organization's policy applies as well. If the organization has turned the feature off, Claude Code shows a different message, `Cloud sessions are disabled by your organization's policy`.